Wealth.com describes its Claude plugin, in the Claude marketplace listing, as "Built for the advisor workflow." Financial advisors ask their questions in plain language and receive answers grounded in their clients' actual documents and estate data. The listing adds that all of this takes place within the firm's authenticated Wealth.com access.